Rhiannon manages 300 Windows laptops at a logistics firm, and most staff have standard accounts with no administrator rights. She worries that each person will have to call the help desk to get the company's Claude app installed.

Her deployment is Claude Desktop on third-party (3P): the standard Claude Desktop app plus a managed configuration that turns on third-party inference mode. On Windows it ships as an `.msix` package, and installing that package needs administrator rights. Administrators therefore provision it once per device for all of that device's users, with Intune or another software-distribution tool. Staff don't install anything themselves. Every user, standard users included, gets the app after their next Windows sign-in, so Rhiannon tells colleagues who don't see Claude yet to sign out and sign back in.